# Design note: where the money goes in a self-hosted Claude Agent SDK service

**Context.** We run agents with the Claude Agent SDK on our own containers and pay for two things: the containers and the Anthropic tokens that sessions consume.

**Relative size of the two costs.** Token cost typically exceeds container infrastructure cost by an order of magnitude or more. A minimally provisioned container costs roughly $0.05 per hour, so ten hours of it come to about $0.50. One long agent session can spend dollars in tokens. Cost work on this service should therefore start with what sessions do, and container size comes second.

**Decision 1: every session gets a turn limit.** The SDK has no top-level session timeout, so no built-in clock ends a session. The bound it does offer counts turns. TypeScript services set `maxTurns` and Python services set `max_turns`, and the agent stops once it has taken that many turns. This limit is a number of turns and should not be described to callers as a duration.

**Decision 2: parallel work is batched.** Some jobs hand pieces of a task to subagents that run in parallel. A large fanout of this kind can hit rate limits. A job with many pieces will go out as several smaller batches and never as a single wide dispatch.

**Decision 3: tokens are accounted per session.** Because tokens are the larger cost, we will track token use for each session.